A developer who needs to create, list, retrieve or delete skills on Claude Platform, or to do any of those four things to a skill's versions, has eight HTTP endpoints to work with. Creation uses `POST`, listing and retrieval use `GET`, and removal uses `DELETE`. Skill-level calls go to `/v1/skills` or `/v1/skills/{id}`, while version-level calls go to `/v1/skills/{id}/versions` or `/v1/skills/{id}/versions/{version}`. Together these endpoints, rooted at `/v1/skills`, make up the Skills API.